Anthropic's article "Building AI agents for startups" recommends building agent systems with modularity from the start. Its reasoning is that a startup's needs will evolve, and redesigning from scratch wastes the progress already made. A modular system, as the article describes it, lets a team swap components and add capabilities without rebuilding everything.